**Why the vault is applied before the deployment**

Order matters when a file-defined Claude Managed Agents deployment uses a vault. The agent and environment can be named by relative path, as in `agent: ../agents/summarizer.md` and `environment_id: ../environments/cloud.yaml`, but the vault has to exist already, because the deployment needs its real `vlt_...` ID. Sync the vault with the Anthropic CLI's `ant apply` (2.18.0 or later), read the ID out of the lock file, and paste it into `vault_ids`, the field that takes no paths.

```sh
ant apply vaults/team.yaml
jq -r '.resources["./vaults/team.yaml"].id' claude-lock.json
```